**Q: Our Zoom Video SDK Unity build started behaving inconsistently after an update. Likely cause?**

Suspect a version mismatch between the wrapper and the native SDK. That is the cause given for inconsistent behavior after an update in the fast decision tree of the Video SDK Unity 5-Minute Preflight Runbook, which belongs to the partner-built Zoom plugin in Anthropic's knowledge-work-plugins repository. Compare the wrapper version in your project with the native SDK version it is running against. The runbook gives related advice for upgrades: re-check SDK version compatibility before deployment updates, and validate current SDK and API names against the docs before release, since names can drift by version.